**Upgrade guide: outgrowing a blanket-approval loop in Claude Managed Agents**

A permission policy in Claude Managed Agents (beta) can make a tool call wait for your confirmation. The simplest Python client approves everything once the session is idle:

```python
with client.beta.sessions.events.stream(session.id) as stream:
    for event in stream:
        if event.type == "session.status_idle" and (stop_reason := event.stop_reason):
            match stop_reason.type:
                case "requires_action":
                    for event_id in stop_reason.event_ids:
                        client.beta.sessions.events.send(
                            session.id,
                            events=[
                                {
                                    "type": "user.tool_confirmation",
                                    "tool_use_id": event_id,
                                    "result": "allow",
                                },
                            ],
                        )
                case "end_turn":
                    break
```

This loop belongs only in a session that has no custom tools and doesn't run in a self-hosted sandbox. Three changes to your application call for a different client.

**You want to refuse some calls.** The event stays the same. `tool_use_id` holds the ID of the tool call event, and `result` takes `"deny"` in place of `"allow"`.

**You add a custom tool**, meaning a tool that your own system executes. For a call whose `evaluated_permission` is `ask`, send the same `user.tool_confirmation`. After allowing the call, run the tool and report back with a `user.custom_tool_result` that carries the event ID in `custom_tool_use_id`. The loop above sends only the first of those two events.

**The agent has workflow runs open, or the session has async tools.** With async tools, the agent can continue while a call waits for your answer. In either situation a call can await confirmation while the session remains `running`, so the idle event is the wrong trigger. Move the decision to the call events themselves: when `agent.tool_use`, `agent.mcp_tool_use`, or `agent.custom_tool_use` arrives with `evaluated_permission` set to `ask`, answer it then.